A retired teacher has weighed his new puppy every Sunday since bringing her home. He would like to see the weights as a rising line, but he wonders whether charting tools are meant only for business figures and whether something so domestic is a fitting use.

Pagespool's Graph Maker plugin in the Claude marketplace names his case outright. The plugin includes a component called `graph-maker`, whose description starts, "Use when someone has numbers and wants to see them as a graph or a chart." The examples it gives for a line graph are temperatures, running times, savings, sales, visitors, prices and the growth of a puppy.

The stated condition has two parts: the person has numbers, and the person wants to see them drawn. His Sunday weights and his wish for a line meet both, just as a shop's sales or a jogger's running times would.